**`tab_opened` browser state change (Claude Messages API)**

`tab_opened` is an entry type in the `state_changes` array of a `browser_state` block, which reports browser state inside a `tool_result`. It marks a tab that the browser toolset call opened and that is still open when the call ends. The entry is the creation delta of the `tabs` inventory, not an event log. Apart from `type`, it carries only `tab_id`. The tab's `title` and `url` belong on its entry in `tabs`, which must include the same `tab_id`.

```json
{
  "type": "browser_state",
  "tabs": [{"tab_id": "t5", "title": "Pricing", "url": "https://example.com/pricing", "active": true}],
  "state_changes": [{"type": "tab_opened", "tab_id": "t5"}]
}
```